An SSH URL can be passed to Claude Code's `/plugin marketplace add` for a plugin marketplace on GitHub Enterprise Server (GHES), the self-hosted GitHub that Team and Enterprise plans can use with Claude Code:

```bash
/plugin marketplace add git@github.example.com:platform/claude-plugins.git
```

This form works only when the machine already trusts the GHES host. Claude Code runs git non-interactively, and it rejects SSH connections to any host missing from the machine's `known_hosts` file. Using an HTTPS URL together with a git credential helper removes the `known_hosts` requirement.